**Q: I handle safety at our site. How do safety issues show up on the floor schematic in Claude for Manufacturing's daily production report?**

The `daily-production-report` skill's rule is that safety leads. A machine with a safety-flagged diagnosis record is outlined in the critical colour and carries the words "see safety block". The safety block itself stays the first thing under the report title, above the schematic.

There is a separate treatment when the safety status is not known. If a diagnosis record is blocked because its `safety_flagged` value is missing, that record does not colour its machine. The machine carries the text "blocked, safety status unknown" instead.